**So a block comes back with `"name": "type"`. How does my handler know it's a desktop keystroke request, and what do I do with it?**

Read two fields together. With Claude's computer use toolset (`computer_toolset_20260801`), `name` identifies the member tool, such as `type` or `left_click`, and `toolset_name` identifies the toolset it belongs to. Route on that pair:

```json
{"type": "tool_use", "id": "toolu_01Ppr3sZ3TnE9m6VUu4RyH2K", "name": "type",
 "toolset_name": "computer", "input": {"text": "pictures of cats"}}
```

For this block, the pair `type` and `computer` selects your typing routine, and `input` supplies the argument. Your application then enters "pictures of cats" in its own environment, a container or virtual machine that you control. Apply the same routing to each `tool_use` block in the response, taking them in order.